**I've done single-cell work for years. Am I right that Claude Science is meant for a whole analysis, follow-up steps included, and not just one-off questions?**

Yes. Anthropic's Claude Science product guide lists Claude Science as best for end-to-end research analysis with full provenance, spanning literature, pipelines, figures and writeup. The guide's example task comes from your field and chains several steps together: "Run QC and clustering on this scRNA-seq dataset, show me the UMAP, then subset to immune cells and redo the marker analysis." That request starts with quality control and clustering on single-cell RNA sequencing data, asks for the UMAP plot, narrows the data to immune cells and then repeats the marker analysis.